**Reading hex values, logo versions and fine print in images**

Whether an image passes a brand check often depends on something small: a printed hex value, which logo version appears, or one line of legal copy. A model has to see those details clearly to judge them. Support for up to 2,576 pixels on the long edge of an image is what makes them legible to Claude Opus 5.5, which reads images at that high resolution.